Alts-brief, a skill in Anthropic's Claude for Financial Advisors plugin, has two separate concentration flags. The concentration flag covers any single manager, strategy or vintage year that makes up an outsized share of the household's alternative-investments book. The unfunded concentration flag names the fund with the largest share of remaining unfunded commitment. The skill describes that fund as the likeliest origin of the next capital call and the one to watch against cash.